A retention analyst at a meal-kit service has two questions about a campaign for lapsed subscribers: when should the emails stop, and what happens if someone returns and later cancels again? Both are covered by the email-sequence skill in Anthropic's Marketing plugin, part of the knowledge-work-plugins repository. Exit conditions answer the first: when a recipient converts, meaning they complete the desired action, they are removed from the sequence. The skill has Claude define what "conversion" means for that particular sequence, which here might be reactivating a subscription. Re-entry rules answer the second by stating whether someone can re-enter the sequence and under what conditions. The skill's own example fits his case: "if a user churns again 90 days later, re-enter the win-back sequence".